Coordinates from the Claude API computer use toolset (`computer_toolset_20260801`) refer to pixels in the full-display screenshots that Claude was given, which may differ from the pixels of the physical screen. When the screen exceeds the model's image limit, the application does three things: it resizes every screenshot before returning it, it stores the scale factor it applied, and it converts each coordinate from Claude back to screen space with that factor. No matching change goes into the tool definition, since the toolset takes no display dimensions.